**How do I get a CSV onto the agent's filesystem so it can process it there?**

Attach the uploaded file as a session resource. On self-hosted Claude Managed Agents, with the Files API (in preview) turned on, the server copies an attached file into the session's sandbox under `/mnt/session/uploads`.

That copy is read-only: the agent can open the CSV but can't change it. For a cleaned-up version, have the agent write a new file under `/mnt/session/outputs`, which clients can download.

Copying has to be active for the file to arrive. Docker Compose starts copying when the Files API is turned on, Kubernetes needs copying turned on as an extra step, and workers that you start yourself need another way to move data in and out.